Four live transcription states are tracked in the captions example that the Zoom plugin for Claude provides for the Windows Meeting SDK. A stopped state corresponds to `SDK_LiveTranscription_Status_Stop`, a started state to `SDK_LiveTranscription_Status_Start`, a subscribed user to `SDK_LiveTranscription_Status_User_Sub`, and a connection in progress to `SDK_LiveTranscription_Status_Connecting`. Each is a value of `SDKLiveTranscriptionStatus`, and the example logs them from a `switch` inside the listener method `onLiveTranscriptionStatus`.

```cpp
void ClosedCaptionControllerEventListener::onLiveTranscriptionStatus(
    SDKLiveTranscriptionStatus status
)
```